Tenants message a property-management app about everything from bin collection days to tangled lease disputes. Its developer wrote a keyword filter that guesses which messages are hard and adds "reason carefully" to those prompts, but the filter guesses badly.

Adaptive thinking in the Claude Messages API replaces that filter, because Claude itself determines whether to think and how much. The setting lives in the `thinking` field of a `messages/create` request, whose `type` is one of four values: `"adaptive"`, `"disabled"`, `"between_tools"`, or `"enabled"`. The app runs on Claude Opus 4.8, which leaves thinking off unless asked, so the request needs:

```json
"thinking": {"type": "adaptive"}
```

Two optional fields can accompany `"adaptive"`. `display` chooses the text that thinking blocks hold, and `block_binding` belongs to preserved thinking and needs the `thinking-binding-controls-2026-08-01` beta. Support for each `type` differs by model.